**How to recover the earlier text of an overwritten memory in Claude Managed Agents**

An agent has rewritten a note in its memory store, the workspace-scoped storage that persists across sessions in Claude Managed Agents, and the previous wording was better. The old text can be found because every mutation of a memory leaves behind an immutable snapshot called a memory version, with an ID that starts with `memver_`. These snapshots are what you audit and what you roll back from.

Memory store endpoints are in beta and take the `agent-memory-2026-07-22` header. Adding `managed-agents-2026-04-01` to the same request returns a 400.

**1. List the history of that one memory.** ListMemoryVersions accepts a `memory_id` filter:

```http
GET /v1/memory_stores/{memory_store_id}/memory_versions?memory_id={memory_id}
anthropic-version: 2026-10-21
anthropic-beta: agent-memory-2026-07-22
x-api-key: <key>
```

The most recent version comes first. A long history can be narrowed further with `operation`, `session_id`, `api_key_id`, `created_at_gte` or `created_at_lte`.

**2. Pick the snapshot.** The `operation` field on each entry says what kind of change produced it: `created`, `modified` or `deleted`. Look past the unwanted `modified` entry to the versions that precede it.

**3. Read the candidate in full.** GetMemoryVersion gives back everything a list entry carries, together with the complete `content`:

```http
GET /v1/memory_stores/{memory_store_id}/memory_versions/{version_id}
```

**4. Write the text back.** Send the recovered text as `content` to UpdateMemory, `POST /v1/memory_stores/{memory_store_id}/memories/{memory_id}`. That call takes an optional `precondition` of the form `{"type": "content_sha256", "content_sha256": ...}`, and a mismatch returns a 409 `memory_precondition_failed_error`. An archived store can't be written to, so this last step needs a store that is still active.